**Q: What phone-number operations fall under Zoom's classic `phone:master` scope?**

The scope reference in the partner-built Zoom plugin of Anthropic's knowledge-work-plugins repository associates `phone:master`, the classic OAuth scope for viewing and managing all sub accounts' Zoom Phone information, with a range of number-management APIs. To bring numbers in, there are Create phone numbers and Activate phone numbers. To release or remove them, there are Unassign a phone number, Delete a phone number and Delete unassigned phone numbers. Get ported numbers details covers ported numbers. Peering phone numbers have their own group, including List peering phone numbers, Update peering phone numbers and Remove peering phone numbers.